A slash command that Yuki is writing for a bookshop's inventory plugin needs to read records and create items. The connected service offers many more operations, and she is tempted to approve them all in one line to save typing.

The plugin-dev plugin's mcp-integration skill, from anthropics/claude-plugins-official, advises against that shortcut. It recommends pre-allowing specific Model Context Protocol (MCP) tools in a Claude Code plugin's commands and warns against pre-allowing all tools with wildcards. The skill files this under permission scoping, a security practice of pre-allowing only the tools that are necessary.

Pre-allowed tools go in the command's `allowed-tools` field. The skill marks the first form below as right and the second as wrong:

```markdown
✅ allowed-tools: [
  "mcp__plugin_api_server__read_data",
  "mcp__plugin_api_server__create_item"
]

❌ allowed-tools: ["mcp__plugin_api_server__*"]
```

Yuki lists her two tools by exact name.